# Design note: logging which model answered a Claude Fable 5.2 request

**Context.** Our shell service calls the Claude Messages API over raw HTTP with `claude-fable-5-2` and the beta `fallbacks` parameter, which re-runs a declined request on another model (`claude-opus-4-8` for us) in the same call. We want a record of each turn's outcome. Cost is one reason: the rescue is billed at the fallback model's rates, and a decline that occurs mid-stream is billed at normal rates.

**Fields we log.**

- `model` names the model that produced the message.
- `stop_reason` equal to `"refusal"` on the final response tells us the whole chain refused, which is possible because the fallback model can also decline.
- Content blocks of `type: "fallback"` mark switch points. There is one for each model that ran and declined in this turn, with `from.model` and `to.model`.

```bash
echo "$response" | jq -r '.content[] | select(.type == "fallback") | "\(.from.model) declined; \(.to.model) continued"'
```

**Rejected option.** We considered counting `fallback` blocks to decide whether a fallback model served the turn. That test misses sticky turns, where sticky routing applies and the response carries no `fallback` block.

**Chosen test.** We look for an entry of `type: "fallback_message"` in `usage.iterations`, a signal that covers sticky turns as well, and require that `stop_reason` is something other than `"refusal"`.

```bash
if [ "$(echo "$response" | jq -r '.stop_reason')" != "refusal" ] && \
   echo "$response" | jq -e '[.usage.iterations[]? | select(.type == "fallback_message")] | length > 0' > /dev/null; then
  echo "fallback model served this turn"
fi
```

The `fallback` blocks stay in the log as the record of where switches took place.